Compaction is a beta feature of the Claude API for long conversations, offered on Fable / Mythos 5/5.1/5.2, Opus 4.6+ and Sonnet 4.6+. Once it is enabled on a request, it watches the input size. When input tokens reach the compaction trigger, a threshold that defaults to 150K, earlier context is summarized automatically. The summarizing happens server-side, so the application does not write the summary itself.